The transparency log (beta) is an append-only, signed record of an organization's Access Transparency events, which document human access to covered content by Anthropic personnel. Verifying it is how a customer checks that the Access Transparency record has not been altered. The log comes with inclusion proofs and consistency proofs, and the customer checks these on its own infrastructure.